**Do I need a beta header on every call once I turn on linked billing?**

*We're adding Claude Platform OAuth linked billing so customers pay through their own Claude organization. Should I put a beta header on all our Claude API traffic, and is this stable enough to depend on?*

You don't need it everywhere. The beta header for linked billing is `user-profiles-billing-2026-10-01`, and the only requests that require it are those that send `billing_policy`. A request without `billing_policy` can leave it off.

On stability, plan for change. Linked billing is in beta on the Claude API, and Claude Platform OAuth is a Beta Service, meaning prerelease software. Anthropic can alter endpoints, parameters and behavior while the beta runs, and the feature might not be suitable for production use.